**An overload counter that reports too few events**

Suppose you count Claude API overloads inside the SDK's handler for status 529 and the total looks low. Two kinds of error bypass that handler. One is a 503 response whose type is `overloaded_error`, which lands with the general 5xx errors. The other is an error event delivered in a stream: with a status of 200 or none, it fits no status or error-code class. Count by `error.type` instead, using `getType()` in PHP, `error_type()` in Rust, `type()` in Java, `Type()` in Go, `Type` in C#, and `type` in Python, TypeScript and Ruby.